**How do I find out whether sensitive data is sitting in our Claude projects and uploaded files, and not only in chats?**

Sentra's integration with the Claude Compliance API covers that range. It discovers sensitive data across projects, chats, prompts, and files, identifies data exposure risks, and extends data security and compliance controls to your AI environments.

The Compliance API is the interface security platforms use to monitor Claude activity. Conversation content, including chats, uploaded files, and projects, is available through it for Claude Enterprise. For Claude Platform, it offers activity feed events and does not offer prompts or model responses. The Sentra setup guide explains how to connect.